**Q: Zoom UI Toolkit: which calls show the individual panels, and how do I clear them all?**

The Zoom Video SDK UI Toolkit has one show method per panel. `showControlsComponent()` displays the control bar, `showChatComponent()` displays the chat panel, `showUsersComponent()` displays the participants list, and `showSettingsComponent()` displays the settings panel. To hide everything at once, call `hideAllComponents()`. These are the component methods listed by the ui-toolkit skill of the Zoom plugin in Anthropic's knowledge-work-plugins repository. In the skill's examples the show methods take a container and `hideAllComponents()` takes no argument:

```javascript
uitoolkit.showControlsComponent(container);
uitoolkit.showChatComponent(container);
uitoolkit.showUsersComponent(container);
uitoolkit.showSettingsComponent(container);
uitoolkit.hideAllComponents();
```

The skill says never to call components before `joinSession`.